**After some tweaking I finally have a Claude Code prompt that works really well on our project. Should I just keep it in a notes file and paste it each time?**

The better next step is to make it repeatable inside Claude Code, in two ways. First, save the prompt as a skill, so anyone on your team can run it as a `/command`. Second, record the conventions Claude learned in CLAUDE.md, so every session starts with that context instead of Claude relearning it.

You can ask Claude Code for help with both. For the skill:

```text
create a /precommit skill for this project that runs the linter and tests, then drafts a commit message
```

For the conventions:

```text
summarize what we did this session and suggest what to add to CLAUDE.md
```